A contractor setting up Claude in Office for a hospitality group is working on a freshly issued laptop with few developer tools. He wants to know whether the process will put software on the machine without telling him.

The `/claude-for-msft-365-install:setup` wizard, which configures the Claude Office add-in to call an organization's own cloud, needs Node.js because its Steps 4 and 6 shell out to `node` and `npx`. It tells Claude to check first:

```bash
node --version
```

If Node is missing, Claude is instructed to ask before installing, since the machine belongs to the admin. With a yes, it uses the admin's package manager, for example:

```bash
brew install node              # Mac
winget install OpenJS.NodeJS   # Windows
```

If the contractor declines, the instruction is to stop there.